The Dext connector for Claude brings an accounting or bookkeeping firm's practice data into Claude, so that users can query their whole client portfolio instead of clicking through it. Its marketplace listing says answers are grounded in live Dext data and offers three sample questions: "which clients have high-severity data health issues?", "what's the VAT position for my practice this quarter?" and "where did the team's time actually go last month?"